A developer running a bug-triage agent on the Claude API removes the top model tier from his cost comparison without testing it. He assumes that a higher tier must always cost more per run.

Tier order cannot be trusted to give cost order, because the measured cost bands of adjacent tiers overlap. In one program, the top tier at low effort was run twice. Its per-run cost came to about 0.8× the mid tier at medium effort in one draw and about 1.5× in the other, and it solved more cases in both. The mid-tier cell was itself a single draw.

Those figures show overlap, and they do not establish that the higher tier is cheaper. The developer should keep the next tier up at low effort in his comparison and measure its cost on his own eval.